**Was the original `organization_id` correct?**

Your answer decides how to respond to two Terraform errors in Google Cloud customer-owned storage setup, part of the Enterprise Frontier Safeguards beta. If it was correct, run the apply with exactly the values from the first time. If the first apply carried a wrong `organization_id`, leave everything untouched and bring in your Anthropic account team. The two errors this test covers read "organization_id differs from the value that Terraform's state keeps" and "Instance cannot be destroyed."